**Comparison: the `reconciliation` and `assetBalance` queries in tres-recon-gaps**

The tres-recon-gaps skill in the TRES Finance plugin for Claude Code runs two TRES Finance GraphQL queries in sequence. The first finds the reconciliation gaps, meaning differences between ledger and on-chain balances. The second adds fiat values and on-chain balances to them.

```graphql
reconciliation(limit: $limit, offset: $offset, endDate: $endDate)
assetBalance(id_In: $ids, limit: $limit, currency: $currency, excludeUnderDelegation: true)
```

| | `reconciliation` | `assetBalance` |
|---|---|---|
| Purpose | Fetch the gaps | Enrich the gaps |
| Main input | The confirmed `endDate`, always passed | All IDs from the filtered `reconciliation` results |
| Limit | Up to 200 at a time | 200 |
| Other settings | `offset` of 0 | Currency `"usd"` |

The variables are, in the same order:

```json
{"limit": 200, "offset": 0, "endDate": "<confirmed-date>"}
{"currency": "usd", "ids": ["<id1>", "<id2>", ...], "limit": 200}
```

Besides `totalCount`, the first query returns for each result `id`, `amount`, `calculatedBalance`, `state`, `status`, `gap`, `pendingTransactionsCount` and `pendingTransactionsTotalAmount`. It also returns `belongsTo` (id, name, identifier) and `asset` (key, identifier, symbol, platform).

Prices come from the second query. Its results carry `calculatedBalance`, `historicalBalance`, `reconciliation` and `fiatValue` (value, unitPrice, fiatCurrency). Claude multiplies the token gap by the unit price to get each row's fiat gap: `fiatGap = reconciliation (token gap) × fiatValue.unitPrice`.

One type detail is flagged as important by the skill. The `id_In` argument of `assetBalance` expects `[String]` and not `[ID]`, so the query declares its variable as `$ids: [String]`.